**Re-enabling an old organization webhook endpoint fails with 409. Nothing about its config changed. Ideas?**

Check whether another enabled endpoint now uses the same URL. Organization webhooks, in beta on the Claude API, refuse with a `409` any request that would make two enabled organization webhook endpoints share a URL. Sending `"state": "enabled"` to `POST /v1/organizations/webhooks/{webhook_endpoint_id}` can do exactly that if someone registered the same address while yours was off. List your endpoints and compare `url` and `state`. You can then give one of them a different URL, or disable or delete the other endpoint first. If no URLs collide, the `409` may instead mean that another request changed your organization's endpoints at the same time, and a retry is the fix for that case.